Security teams reviewing the new unified Claude experience on an Enterprise plan should tell two virtual machines apart. The cloud sandbox, where Claude runs code and works with files, is managed by Anthropic, so the organization's monitoring sensor doesn't cover it. The VM on a user's computer is different: an organization can run its endpoint detection and response (EDR) sensor inside it, using its device management (MDM) tool. That capability is in beta.